Priya maintains a long-running Claude Code session that she controls from elsewhere. When Claude Code sends a dialog to her remote client and she is away from it, the dialog is cancelled before she returns, and she wants a longer window.

The `dialogExpiry` setting in Claude Code controls that deadline. It covers dialogs that Claude Code forwards to a remote client, such as a Remote Control or SDK host, and it also covers the approval dialog for a held cross-session message. She needs Claude Code v2.1.224 or later, and she can put this in her user settings file, `~/.claude/settings.json`:

```json
{
  "dialogExpiry": "10m"
}
```

Two kinds of prompt are outside its reach. Permission prompts and `AskUserQuestion` questions use their own flows, so changing `dialogExpiry` does not alter how they are handled.